**A user goes to lunch mid-conversation and replies an hour later. What happens on the self-hosted side?**

The conversation can continue. A self-hosted worker for Claude Managed Agents (beta) finishes with a session that has been idle for its idle limit, which defaults to 60 seconds, or to 30 minutes for workers started by the `cma-sandboxes` Helm chart (its `sandbox.idleTimeout` setting). The session itself stays open. When the user's message arrives as a new event, a worker claims the session, either the same one or another, and downloads the attached memory stores again.

Idle time with a `requires_action` stop reason doesn't count toward that limit. Apart from idling, a worker finishes with a session in two other cases: the session ends, or you stop the session's work item.